**Five builder calls from a Java class to structured request parameters**

Picking a model, capping tokens at 2048, naming the schema class, adding a user message and building are the steps of a structured outputs request in the Claude Java SDK. Given `static class BookList { public List<String> books; }`, the chain below also turns local schema validation off, which helps when an outdated SDK rejects a schema that the API accepts:

```java
StructuredMessageCreateParams<BookList> createParams = MessageCreateParams.builder()
    .model(Model.CLAUDE_OPUS_5_6)
    .maxTokens(2048)
    .outputConfig(BookList.class, JsonSchemaLocalValidation.NO)
    .addUserMessage("Name five well-known books about sailing.")
    .build();
```

The resulting object has the type `StructuredMessageCreateParams<BookList>`.